The first run of `/eval-builder`, a public beta command in Claude Code, has three steps:

1. **Find past bugs.** Claude looks for pull requests that introduced a bug you later fixed and saves them as a test set.
2. **Test the review.** `/code-review` reviews every pull request in the set as it was when you merged it, which shows the bugs it catches.
3. **Fix the gaps.** You add a `REVIEW.md` rule for the missed bugs and run the test again to learn whether the rule helped.